**My slash command is supposed to prompt me with choices, but nothing shows up. What do I check?**

For questions that fail to appear, the troubleshooting guide in the command-development skill (plugin-dev plugin, anthropics/claude-plugins-official) gives three checks. First, verify that AskUserQuestion, the tool that displays the questions in Claude Code, is listed in the command's `allowed-tools` frontmatter, as in `allowed-tools: AskUserQuestion, Write`. Second, check that the question format is correct; in the skill's parameter example, each question has `question`, `header`, `multiSelect` and `options`, and each option has a `label` and a `description`. Third, count the entries in the options array, which should hold 2-4 items.